Each morning a senior developer opens a long queue of colleagues' proposed changes and spends hours working out what each one does before she can comment. Factory makes a product for this step, the Review Droid, which Anthropic's Factory case study describes as one of the company's key products. Droids are Factory's AI-powered systems for software engineering, and this one, powered by Claude, automates the code review process. Once deployed, the Review Droid analyzes pull requests, provides contextualization, leaves inline comments and helps other reviewers understand the changes. The case study says it reduces the time engineers spend on routine tasks, which lets them focus on higher-level problem-solving.